**ReadResourceRequest**

ReadResourceRequest is the message that a Model Context Protocol (MCP) client sends when it needs data from a resource, a read-only endpoint on an MCP server. The request carries a specific URI, which is essentially the address under which the resource exposes its data. On receiving it, the server responds with the requested information. A request with the URI `docs://documents`, for instance, gets back whatever the server exposes at that address.